Five of the six platforms that serve Claude Sonnet 4.6 identify it with one shared string. They are the Claude API, Microsoft Foundry, Claude Platform on AWS, Claude Models on Google Cloud (Google managed) and Claude Models on Google Cloud (Anthropic managed). To request Claude Sonnet 4.6 on any of these five, a developer uses this model ID:

```
claude-sonnet-4-6
```